A team testing its support agent on Claude Opus 5.6 is happy with the answers but wants them to arrive sooner. Changing models is not the opening move. Claude Haiku 5.5 is the option for later, when retrieval-augmented generation (RAG), tool use or lengthy prompts continue to make responses too slow after a simpler adjustment has been tried. That simpler adjustment keeps the current model and changes one setting: lower the effort level.